It can be tempting to configure safeguards the moment a new staff organization for Claude exists, but doing so while a zero data retention copy is pending halts that copy. Adding a customer-managed key there has the same effect, and so does switching off Anthropic Human Review. The setting being copied is Legacy zero data retention (Legacy ZDR). Once it shows as on, you can set up Enterprise Frontier Safeguards (EFS), currently in beta, in a new workspace of that internal organization.